**Twenty-four tools, three without the data_ prefix**

Of 24 tools in one Claude marketplace listing, 21 have names starting with `data_`. The exceptions are `ask_webflow_ai`, `asset_tool` and `designer_tool`. This tool set belongs to the Webflow plugin for Claude, which connects Claude to Webflow, a visual platform for building and running professional websites, and lets a user work on a site from a prompt.